**Prompt caching savings on Claude Opus 5.5**

Prompt caching, which lets Claude API requests read repeated context from a cache, saved 85% on Claude Opus 5.5 in Anthropic's 20-issue triage job. The figure comes from re-pricing the recorded token counts of three sessions at the model's default effort, `medium`, with the 5-minute cache and no pauses. Sessions averaged $1.02 USD, compared with $6.93 USD when every input token was charged at the input price, a factor of 6.8.